**Q: Uploaded a file, got an ID. How does a new Managed Agents session see it? Ruby.**

Mount it as a resource when you create the session. Resources are the things attached to a session, and a file resource is a hash with `type: "file"`, the uploaded file's ID in `file_id`, and a `mount_path` saying where it is mounted:

```ruby
session = client.beta.sessions.create(
  agent: agent.id,
  environment_id: environment.id,
  async_tools: {type: "enabled"},
  resources: [
    {type: "file", file_id: file.id, mount_path: "/data.csv"}
  ]
)
```

Here `file` is the object that `client.beta.files.upload` returned, while `agent` and `environment` were created earlier with `client.beta.agents.create` and `client.beta.environments.create`. The `resources` array sits beside the usual session arguments, including `async_tools: {type: "enabled"}` as shown.